**Does `--drain-marker-file` make a Claude Code self-hosted runner shut down more gently?**

No, it changes only how the exit is reported. The flag (`SELF_HOSTED_RUNNER_DRAIN_MARKER_FILE`, unset by default, v2.1.271 or later) names a file that your host writes before sending `SIGTERM` to announce a graceful drain. If the file exists as the drain starts, the runner reports its exit to Anthropic as a host drain instead of a plain shutdown signal.

The drain runs the same as without the flag, including the `--drain-wait-sec` hold for in-flight turns and background tasks. Choose a path on a local filesystem that sessions can't write to. Self-hosted environments are in public beta on Team and Enterprise plans.